A dating app's finance analyst asks for a credential so that she can chart token spending. The platform engineer assumes he can hand over something limited to cost figures, and he has been passing such secrets to anyone who asks.

He should narrow that habit. A Console Admin API key manages a whole Claude Console organization and has no scopes to choose. If it is created while the Safety Cases API is available to the organization, the key can also read and respond to that organization's Safety Cases. This access can't be left out when the key is made.

The control he has is over people: limit who can create a key and who holds one. Creating a key at `platform.claude.com/keys/admin-keys` takes the admin role. He can keep the secret in a secrets manager, run the cost report himself, and send the analyst the results.